When one Claude API request is refused by a first model and then answered by a second, two sets of prices can be involved. A billed try by the first model uses that model's prices, and the second model's try uses its own. No fee is added on top for the retry mechanism itself. This is the pricing rule of server-side fallback, a beta feature.